**We rotated our encryption key for self-hosted Claude Managed Agents after a suspected leak. I figure that closes the issue?**

One hole remains. Anyone who has the earlier encryption key and an old backup can still sign workers' tokens, so the signing key needs replacing too. Do it during the upgrade, right after you back up the database.

First, make sure that every server has stopped. Then run this in your database:

```sql
DELETE FROM store_config WHERE key = 'worker_token_key';
```

You don't have to generate a replacement yourself. The new release creates another key when it starts.